**The mcpdo daemon**

The mcpdo daemon is part of the MCP Inspector (v2), the developer tool for the Model Context Protocol. It is a long-lived process, and it holds live connections while it runs. Two protections guard it: a token, and same-user file permissions. It is one of the areas covered by the Inspector's threat model, alongside the web backend, Docker, secret storage and stdio servers.